**Why a FastMCP import fails**

When the line `from mcp.server.fastmcp import FastMCP` fails in a Python MCP server project, check which version of the MCP Python SDK is installed. The import belongs to version 1 and breaks on version 2, because the second version gave the class a new name: `MCPServer`. To keep existing FastMCP code working unchanged, install `"mcp[cli]<2"`, which selects version 1 of the SDK.